# Which MCP server should you connect to Claude Code?

Claude Code reaches outside services through MCP (Model Context Protocol) servers. Many servers already exist, so start from the job you want Claude to do and find the matching one.

| What you want Claude to do | Server |
|---|---|
| Discover and fix bugs logged in Sentry automatically | `sentry-mcp` |
| Automate a browser for testing and troubleshooting | `playwright-mcp` |
| See your Figma designs | `figma-context-mcp` |
| Access Confluence and Jira | `mcp-atlassian` |
| Scrape the web | `firecrawl-mcp-server` |
| Post Slack messages or reply to specific threads | `slack-mcp` |

## Telling similar needs apart

**Browser automation or scraping?** Both involve the web, but the servers serve different purposes. Choose `playwright-mcp` when Claude should operate a browser in order to test something or troubleshoot it. Choose `firecrawl-mcp-server` when the goal is web scraping.

**Logged errors or tickets?** A bug recorded in Sentry points to `sentry-mcp`, which lets Claude find it and fix it. Work that is described in a Jira ticket points to `mcp-atlassian`.

**Jira or Confluence?** No choice is needed between these two, because `mcp-atlassian` gives Claude access to both.

**A new message or a reply?** The `slack-mcp` server covers both cases. Claude can post a message or respond within a particular thread.

**Working from a design?** When the reference for a piece of work lives in Figma, `figma-context-mcp` is the server that exposes those designs to Claude in Claude Code.